# Decision guide: which Claude Code slash command to type

Several slash commands changed in Claude Code releases from the first week of July 2026. The entries below match a need to the command, with the version that set the behavior.

**You want a quick look at a pull request.** Type `/review <pr>`. Version 2.1.202 (July 6, 2026) returned it to a fast single-pass review.

**You want several agents to review a pull request.** Type `/code-review <level> <pr#>`. As of 2.1.202 this was the command for the multi-agent review, and `<level>` is the effort level you choose.

**You are designing a chart or dashboard.** Use the `/dataviz` skill, which arrived in 2.1.198 (July 1, 2026). It supplied design guidance for charts and dashboards and came with a color-palette validator that could be run.

**You need more than one skill for a single request.** Stack them at the start of the prompt:

```text
/skill-a /skill-b do XYZ
```

Version 2.1.199 (July 2, 2026) made this form load every leading skill, to a maximum of 5. Earlier versions loaded just the first, so `/skill-b` in the example would not have been loaded.

**You want to create or change a subagent**, meaning an agent that Claude delegates work to. The `/agents` wizard is not the route, because 2.1.198 removed it. Ask Claude to create or manage the subagent, or edit `.claude/agents/` yourself.